"The agent says my file doesn't exist," reports a developer building a fleet fuel-usage dashboard on Claude Managed Agents (beta). She uploaded a CSV through the Files API, attached it to the session, and told the agent to open `/data.csv`. Her resource entry, in TypeScript, was this:

```ts
resources: [
  { type: "file", file_id: file.id, mount_path: "/data.csv" }
]
```

The attachment is fine, and the prompt is wrong. The `mount_path` of a `file` resource is rooted under `/mnt/session/uploads/`, even though it starts with a slash. Her file therefore sits at `/mnt/session/uploads/data.csv`, and it was never placed at `/data.csv`.

The fix is to name the full path in the prompt: "Read `/mnt/session/uploads/data.csv` and total the fuel cost per truck." Any prompt that points the agent at a mounted file should spell out the complete `/mnt/session/uploads/...` location.